**Q: One service, many customers, all on the Claude Agent SDK. How do I keep each customer's settings and memory apart?**

This is multi-tenant isolation, and three options do the work: `settingSources` (TypeScript) / `setting_sources` (Python), `env` and `cwd`.

The setting sources list controls which settings files and CLAUDE.md files load. By default the user, project and local sources all load, and `[]` skips all three. The `cwd` option sets the working directory, which determines whose project settings and hooks load, where skills are discovered, and which project a stored session belongs to. The `env` option sets environment variables for the Claude Code process.

Note how `env` differs by language. TypeScript replaces the subprocess environment, so spread `process.env` into it to keep variables such as `PATH`. Python merges your values over the inherited environment.